# Five mistaken assumptions about auditing with the Claude Tag API

**"Any Claude organization can call it."** The Claude Tag API is restricted to Claude Enterprise organizations. It is a beta feature with the header `experimental-claude-tag-2026-10-21`.

**"A Bundle is a single connector."** A Claude Tag Bundle is a named set of access, which can include things such as connectors and repositories. The API shows which Slack channels and workspaces it is attached to, and these attachments are called targets.

**"I can ask a channel for its Bundles."** No endpoint does that, for a channel or for a workspace. The relationship is read from the Bundle side: call List Bundles, list the targets of each one, and match the IDs. A target's `slch_` ID matches a channel. Its `slws_` ID matches a workspace and the channels in that workspace.

**"The API lists are the whole picture."** Some access and some channels are left out, so claude.ai has to be checked too. For example, Bundles that Claude Tag manages aren't listed, and channel lists contain only channels that are set up.

**"Every setting has exactly one source."** A channel read with inherited values includes `sources`, which names the level behind each setting. Instructions are the exception to the single-object shape, because the text of every level is joined. A parser has to expect a list there:

```json
"instructions": [{ "type": "slack_default" }],
"guest_policy": { "type": "default" }
```

In this excerpt, the instructions come from the organization's Slack defaults, and the guest policy is the built-in value.